**Can I alert on `usage.input_tokens` to watch my prompt growing?**

*It worked fine as a prompt-size gauge before I added the advisor.*

With the advisor tool (beta, type `advisor_20260301`) the top-level value overstates prompt size. It is a sum across all executor iterations, and each iteration re-sends the growing conversation, including output from earlier iterations. A response with executor iterations of 412 and 1348 input tokens reports 1760, which exceeds either figure.

Read `usage.iterations` instead. Entries of `type: "message"` give the executor's numbers per iteration, and `advisor_message` entries give the advisor model's, which the top-level fields omit. Cost-tracking logic should be built on the same breakdown. Top-level `output_tokens` and `cache_read_input_tokens` are also sums over executor iterations.